`/exit` is the Claude Code command that exits the CLI, and `/quit` is its alias. One case behaves differently. In an attached background session, the command detaches you from that session, and the session keeps running. Whether `/exit` closes the CLI or detaches thus depends on the kind of session you type it in.

```
/exit
```